An onboarding call for a grant-writing assistant stalls. The nonprofit wants the tool's Claude usage on its own account, but the program coordinator on the call holds neither an administrative nor a billing role there.

Setting up Linked billing, the beta feature of Claude Platform OAuth on the Claude API that lets a customer pay through its own Claude organization, has steps on both sides:

1. The developer creates a user profile, a record in the developer's organization that stands for the nonprofit.
2. Someone at the nonprofit clicks the "Link your Claude organization" button inside the product.
3. That person approves the developer's OAuth app on Claude's approval page.

Approval requires the Admin or Billing role in the nonprofit's Claude organization, so a colleague with one of those roles has to do it. The approver can also set a monthly spend cap for the app.